**I'm fairly new to our company's Claude Team account. I heard computer use is arriving for Team plans, so I assume it just turns on for everyone once it gets to us?**

It doesn't switch on by itself. Computer use is rolling out gradually, in beta, to Claude Team and Enterprise plans, and it stays off until an Owner or Primary Owner turns it on for the organization. Two things must happen before you can use it: the gradual rollout has to reach your organization, and someone with the Owner or Primary Owner role has to enable it. If you want it, ask one of those people.